**Decision guide: which Anthropic resource fits your Claude question?**

People arrive at Claude with different goals, and Anthropic offers a separate destination for each. Match your situation to one of the cases below.

**You want to talk to Claude.** Go to claude.ai (https://claude.ai). It is the destination for users who are looking to chat with Claude.

**You are a developer drafting a prompt.** Open the Claude Console at https://platform.claude.com/. There you can write a prompt and test it from the browser.

**You are estimating cost.** Base token prices are only part of the picture. Claude Opus 5.6, for instance, costs $4 per million input tokens and $20 per million output tokens at base rates. Anthropic's Pricing page holds the complete pricing for Claude Platform, including batch discounts and prompt caching rates.

**You need to know how long a model will stay available.** Read the Model deprecations page. Anthropic uses it to publish the lifecycle status and retirement commitments of every Claude model.

**You have a question that these resources don't answer.** Two channels are open: Anthropic's support team at https://support.claude.com/ and the Discord community at https://www.anthropic.com/discord.

The addresses claude.ai and platform.claude.com are easy to mix up. The first is for conversation with Claude, and the second hosts the Console, where prompts get built and tested.